No `pattern` value and no header accompany one kind of lost reasoning on the Claude API. It happens when fallback code, a router or per-turn model selection hands the conversation to a model that cannot read the existing `thinking` blocks. The request still succeeds, since unreadable blocks are dropped rather than rejected. Preserved thinking runs this test, called the model check, ahead of the prefix check that looks for history edits, and its outcome is named `model_binding_mismatch`.